`modelDiscoveryEnabled`, the Claude Desktop on 3P key that fills the model picker from the provider at launch, counts as on when unset, with one exception. With a gateway or the Claude API, also on AWS or Google Cloud, the app skips discovery when `inferenceModels` (the configured model list) is set and uses no tier aliases. A tier alias is a name such as `sonnet` used in place of a full model ID.